**Finding the files Claude made, and not repeating yourself next week**

A podcast producer asks Claude for show notes after each recording. He wants them saved beside the episode transcripts, and he is tired of explaining the show's format each time.

With a Cowork project set up for the podcast, holding the transcripts folder and his format rules as instructions, the routine is short. He selects the project in the sidebar, which starts a new Cowork session with the project's folders mounted and its instructions applied.

Files that Claude creates land in the project's folders, so the show notes end up there rather than somewhere he has to hunt for. What Claude learns during the session is saved to the project's memory, a store scoped to that project that persists across sessions, so it is available when he returns for the next episode.